**A teammate told me prompt caching is among the HIPAA-ready features of Claude's Messages API. Is she right, and what else is on the list?**

She is right. On the Claude Platform, the HIPAA-ready feature set in the Messages API includes prompt caching, web search, and structured outputs. The Messages API is one of the building blocks the Claude Platform provides for integrating Claude into an application. Anthropic says that coverage is expanding over time. Healthcare customers on the platform can sign a BAA (business associate agreement), and doing so carries no Zero Data Retention requirement.